**Research agents and the Claude Agent SDK**

A traditional workflow automation follows steps fixed in advance. A research agent works differently: it explores external systems on its own and adjusts its strategy to what it finds. It pursues promising leads, synthesizes sources that conflict, and judges when it has gathered enough to answer. The Claude Agent SDK is built for agents of this kind, which run without a predefined workflow.

Two properties make research an ideal agentic use case. First, the question alone does not hold the answer, so the agent has to interact with outside systems such as search engines, databases and APIs. Second, the route appears only during exploration. Whether to look up a company's financials or its regulatory filings depends on what the agent discovers about the business model. Competitive analysis, technical troubleshooting, investment research and literature reviews follow the same pattern, because the information they need isn't available upfront.

In its simplest form, a research agent searches the web and synthesizes the findings. The Python SDK expresses this with the `query()` function and the built-in `WebSearch` tool:

```python
from claude_agent_sdk import ClaudeAgentOptions, query

messages = []
async for msg in query(
    prompt="Research the latest trends in AI agents and give me a brief summary.",
    options=ClaudeAgentOptions(model="claude-opus-5-5", allowed_tools=["WebSearch"], setting_sources=[]),
):
    messages.append(msg)
```

No line of this code lists search terms or orders the steps. The agent, running on `claude-opus-5-5`, chooses when to search, which queries to run and how to combine the results. The program iterates asynchronously over the messages and collects them.